Environment variables and MCP authentication reach a session from the same place in the Claude Managed Agents beta: vault credentials. A vault is identified by an ID such as `vlt_abc123`. To give a session those credentials, the CreateSession request lists the vault in an array, written `["vlt_abc123"]`. That array is the value of `vault_ids`, an optional field set on the session, while the MCP servers themselves are declared in the agent's `mcp_servers`.